Launch of a patent-landscape research tool is on hold because its developer believes a restricted model, Claude Mythos 5.2, will produce better reports than the one already in use.

Waiting gains nothing in capability. Claude Mythos 5.2 offers the same capabilities as Claude Fable 5.2 and shares its specifications and pricing, including the 1M-token context window and $8 / $40 per million input / output tokens. The difference is who can use it. Anthropic offers Claude Mythos 5.2 only to organizations verified through its verification programs, such as the Cyber Verification Program.

The tool can ship on `claude-fable-5-2`. An organization that does want Claude Mythos 5.2 has two ways to ask: apply to the verification program that covers its use case, or contact its account team.